**Q: Reviewing a pull request where the Claude client is built with `.apiKey("...")` and a literal string. The author says that's the standard way in Java. Is it?**

It is a supported form, though not the default. The Anthropic Java SDK offers the builder method for the case where a specific key must be injected:

```java
AnthropicClient client = AnthropicOkHttpClient.builder()
    .apiKey("your-api-key")
    .build();
```

Outside that case, ask the author to switch to the preferred call and remove the hardcoded key:

```java
AnthropicClient client = AnthropicOkHttpClient.fromEnv();
```

`fromEnv()` finds Claude API credentials in `ANTHROPIC_API_KEY`, in `ANTHROPIC_AUTH_TOKEN`, or in an `ant auth login` profile. The imports for both versions are `com.anthropic.client.AnthropicClient` and `com.anthropic.client.okhttp.AnthropicOkHttpClient`.